**Finding contractor payments made through PayPal**

A business assembling its year-end 1099 list needs to know what it paid out through PayPal, so only outgoing "Goods & Services" payments for the tax year count. Incoming money stays out of the pull, as do refunds, disputes, transfers between the business's own accounts and personal payments marked "Friends & Family". What remains is recorded by date, by transaction type of "Payment" or "Business Payment", and by recipient name or email, with amounts aggregated into one annual total per recipient. These are the PayPal instructions Claude receives from tax-season-organizer, a skill in Anthropic's Small Business plugin.